**Which levels contribute to a Claude Tag channel's instructions**

Text from several settings levels can be joined into the `instructions` of a Slack channel set up for Claude Tag, so the Anthropic Terraform provider (public beta) reports the contributors as a list. The broadest level comes first, matching the order of joining, and an empty list means that no level adds text. Each entry is built from the read-only attributes `default`, `slack_channel`, `slack_default`, `slack_grid_channel`, `slack_parent_channel` and `slack_workspace`. In the `anthropic_beta_claude_tag_slack_channel` data source, that list is:

```
sources.instructions
```